**Q: My remote MCP server expects a token. Where in the Claude request does it go?**

Put it in the `authorization_token` field of that server's connection definition. With the MCP connector, a beta feature of the Messages API enabled by the flag `mcp-client-2025-11-20`, each server is one object in the `mcp_servers` array:

```json
{
  "type": "url",
  "url": "<server URL>",
  "name": "<server-name>",
  "authorization_token": "<optional>"
}
```

`type` is the string `"url"`, `url` is the server's address, and `name` is the label that the rest of the request uses for the server. The token field is optional, so a definition for a server that needs no token can leave it out. The definition alone is not enough: `tools` also needs an `mcp_toolset` entry whose `mcp_server_name` matches that `name`.